An independent cinema wants an agent to read its staff channels and post schedule changes in Slack. The access token is sorted, but the developer also holds a token URL, a client ID, two scopes, a refresh token and a client secret, and he needs a layout for them. In Claude Managed Agents (beta), they belong in the `refresh` array of an `mcp_oauth` credential, the type that a vault (a credential store) uses for OAuth-protected MCP tool servers. In PHP, the Slack version looks like this:

```php
'refresh' => [
    'token_endpoint' => 'https://slack.com/api/oauth.v2.access',
    'client_id' => '1234567890.0987654321',
    'scope' => 'channels:read chat:write',
    'refresh_token' => 'xoxe-1-...',
    'token_endpoint_auth' => [
        'type' => 'client_secret_post',
        'client_secret' => 'abc123...',
    ],
],
```

This block sits inside `auth` on `$client->beta->vaults->credentials->create`. The two scopes form one space-separated string, and `client_secret` is one level deeper, under `token_endpoint_auth`.